An IT helpdesk analyst has finished an animated emoji, `my.gif`, and wants to know before uploading whether it is fit for Slack. Some days a yes or no is enough for him, and other days he wants details.

The slack-gif-creator skill in Anthropic's anthropics/skills repository has a module for this, `core.validators`, which checks whether a GIF meets Slack requirements. It offers two functions. `validate_gif` performs a detailed validation and returns two values, `passes` and `info`. `is_slack_ready` is the quick check and can sit directly in an `if` statement.

```python
from core.validators import validate_gif, is_slack_ready

# Detailed validation
passes, info = validate_gif('my.gif', is_emoji=True, verbose=True)

# Quick check
if is_slack_ready('my.gif'):
    print("Ready!")
```

The skill's example passes `is_emoji=True` and `verbose=True` to the detailed check, which matches his emoji file. The quick check is called with only the filename.